An archivist's script submits several thousand catalogue entries to Claude for summaries, then immediately tries to download the answers. It crashes because the download link it expected is empty.

In the Claude API's Message Batches API, the answers arrive as a `.jsonl` file, and the batch object's `results_url` field points to it. The field is specified only once processing ends, so before that it has no URL to fetch. In the example response the address has this form:

```
https://api.anthropic.com/v1/messages/batches/<batch id>/results
```

The script should wait until `processing_status` is `"ended"`, which happens when every request has succeeded, errored, been canceled or expired, and then read `results_url`. Results in the file are not guaranteed to follow request order, so the archivist matches them to catalogue entries by `custom_id`, the ID given to each request at submission.